Tool-calling latency is the delay that tool use adds to a Claude API interaction. Each tool call means one additional round trip at minimum; for a client-executed tool, the model asks, the application executes and reports back, and the model continues. When the response is trivial, this delay can dominate the total. Tool use does not fit such lightweight tasks, because the overhead may be larger than the work being done.